A user who tells a coding agent to "scan and fix localhost" or to "remediate accessibility until clean" is making a request that Deque's Axe Accessibility plugin assigns to a particular skill. The same skill is intended for "run the accessibility loop", "audit accessibility" and "fix all a11y issues on this page", where a11y is short for accessibility. In the plugin's Claude marketplace listing, that skill is `mcp-audit`.